A thinking title, one of the beta status lines the Claude Messages API streams while Claude thinks, arrives as its own `thinking_delta` within a `content_block_delta` event. The string ends in a newline:

```sse
event: content_block_delta
data: {"type":"content_block_delta","index":0,"delta":{"type":"thinking_delta","thinking":"Outlining the bulk copy and change capture step.\n"}}
```

The interface should display the most recent title. Some events carry an empty `thinking` string, and those should be skipped.